**Claude on by default, with channels free to differ**

A Claude Enterprise organization can make Claude active across Slack while channels with their own value keep it. Two cautions come first: review the Claude Tag spend limit if the workspace is newly connected, and list every stored workspace setting you want, since the first apply clears the rest permanently.

```hcl
data "anthropic_beta_claude_tag_slack_workspace" "main" {
  find_one_by = {
    slack_workspace_id = "T01ABCD2EFG"
  }
}

resource "anthropic_beta_claude_tag_slack_workspace" "main" {
  id = data.anthropic_beta_claude_tag_slack_workspace.main.id

  settings = {
    enabled = true
  }
}
```

This Terraform configuration calls the beta Claude Tag API through the `anthropic_beta_claude_tag_slack_workspace` resource.